Cowork's side-by-side carousel displays Canva designs correctly, and it is triggered when all the designs arrive together in a single grouped batch. Listing them one by one, as in "Hero 1 / [image] / Hero 2 / [image]", instead leaves the owner with broken gray "Show Image" placeholders. On that reasoning, Claude is told to group every design into one response and add just one question below the carousel about which to keep. The guidance belongs to the social-content-engine skill of Anthropic's small-business plugin.